`claude-opus-4-7`, `claude-opus-4-8` and `claude-sonnet-5` entered the Anthropic Go SDK in three separate releases. Version 1.37.0 (2026-04-16) added `claude-opus-4-7` together with token budgets and `user_profiles`. Version 1.46.0 (2026-05-28) added `claude-opus-4-8`, mid-conversation system blocks and the `usage.output_tokens_details` field. Version 1.54.0 (2026-06-30) added `claude-sonnet-5`.